**Of all the charts in an initiation report, which ones does the initiating-coverage skill say can't be left out?**

Four are mandatory in the quality checklist that Claude runs in Task 5 (Report Assembly) of the initiating-coverage skill, part of Anthropic's equity-research plugin:

- Revenue by Product, as a stacked area chart
- Revenue by Geography, as a stacked bar chart
- DCF Sensitivity, as a heatmap
- Valuation Football Field

Each has to be embedded in the Word document. The full report carries 25-35 charts, and these four are checked by name. If one is missing, the skill tells Claude to fix the report before delivering it.